**Reading a key's full resource name, and producing it for Claude CMEK**

The Google Cloud part of setting up a customer-managed encryption key (CMEK) for Claude ends with a single string. Whoever adds the Google Cloud KMS key in Claude needs the key's full resource name:

```text
projects/<your-project-id>/locations/<region>/keyRings/<your-keyring-name>/cryptoKeys/<your-key-name>
```

Its four variable parts are the project ID, the location, the key ring name and the key name. For a project `northwind-prod` with a ring `claude-ring` in `us-east5` holding a key `claude-cmek`, the name reads:

```text
projects/northwind-prod/locations/us-east5/keyRings/claude-ring/cryptoKeys/claude-cmek
```

The first three parts describe the key ring. If you have a ring to reuse, nothing needs creating at this level. Otherwise the gcloud CLI makes one:

```bash
gcloud kms keyrings create claude-ring \
  --project=northwind-prod \
  --location=us-east5
```

Once the key exists in that ring, there are two ways to retrieve the full name without assembling it by hand. On the command line, `gcloud kms keys describe` with `--format="value(name)"` prints it:

```bash
gcloud kms keys describe claude-cmek \
  --project=northwind-prod \
  --location=us-east5 \
  --keyring=claude-ring \
  --format="value(name)"
```

In the Google Cloud console, open the key ring details page, open the **Actions** menu for the key, and click **Copy resource name**. Pass along the entire string, since the key name alone is only its last segment.

An engineer who prefers assistance with the setup as a whole can hand it to Claude Code, which sets up the feature from this prompt:

```text
/claude-api help me configure a customer-managed encryption key with Google Cloud KMS
```